Three answers are possible when asking whether a model has fast mode on Claude Models on Google Cloud (Anthropic managed). It is yes for Claude Opus 5.5, Claude Fable 5.2 and Claude Mythos 5.2. It is unconfirmed for most other models. It is no for two: one has fast mode solely on the Claude API (Messages and Managed Agents), and that is Claude Opus 5; the other answers `speed: "fast"` with a 400 error, and that is Claude Opus 4.6.